**Referring to a tool the user has not yet chosen**

One user of Anthropic's Data Analyst plugin may connect Snowflake, another may connect BigQuery, and a third may use a different warehouse with an MCP server. The plugin's files cover all of these cases with one reference, `~~data warehouse`, which stands for the warehouse that the user actually connects. This is an instance of the general form `~~category`, the placeholder that the plugin's files use for the user's connected tool in a given category. The plugin is published in the anthropics/knowledge-work-plugins GitHub repository.